A university lab manager wants the lab's small Claude Console organization to share the login setup of the department's Claude Team organization. Before asking, he lists the lab's members and notices a visiting researcher signed up with another institution's email address.

Merge Organizations on claude.ai links an invited organization to the Team organization's parent organization, which stores single sign-on (SSO) settings. Four requirements apply:

- The initiating Team or Enterprise organization must have verified domains in its parent organization.
- All members of the invited organization must have email addresses matching those verified domains.
- An Admin (Console) or Owner (Claude) of the invited organization must approve the merge.
- The invited organization can't already belong to another parent organization.

The visiting researcher's address fails the second requirement, so the lab can't be merged while that member's email is outside the verified domains.